Tasting notes for a wine importer's catalog come from Claude in Microsoft Foundry, on an Azure subscription where Anthropic has enabled legacy zero data retention (Legacy ZDR). The developer wants to try another model and learns that it belongs to a group with its own retention rule. Does the subscription's arrangement already take care of that?

Not by itself. The group is Covered Models, which require 30-day data retention unless the customer qualifies to use them with zero data retention. Even with Legacy ZDR on the subscription, he has to ask the Anthropic account team whether the importer qualifies.

If it doesn't, he can use a Covered Model on Foundry with 30-day retention. The steps to follow are in the support article "Data retention practices for Covered Models" (https://support.claude.com/en/articles/15425996-data-retention-practices-for-covered-models). The Claude Console steps are not the ones to use for Foundry.